`POST /v1/environments/{id}/work/{work_id}/stop` stops one work item in a Claude Managed Agents self-hosted environment and returns `work.state`. The CLI counterpart is `ant beta:environments:work stop`, and the Python SDK counterpart looks like this:

```python
client.beta.environments.work.stop(work_id, environment_id=environment_id)
```

The endpoint is part of the control plane: it takes `x-api-key` instead of the environment key and uses the `managed-agents-2026-04-01` beta header. Call it from outside the worker host, because a key set there is organization-scoped and exposed to agent tool calls.